A project sponsor at a logistics company hears that the migration tool his engineers use tallies results as well as commands. He asks which results are tallied.

The Code Modernization plugin for Claude Code counts outcomes in its telemetry. `rules` and `p0` are the business rules found and the critical ones among them. `rev_ok` and `rev_wrong` are rules a person confirmed and rules a person marked wrong. For old-versus-new comparison, `eq_cases` is cases run, `eq_diff` is differences or missing outputs nobody approved, and `eq_appr` is differences a person approved, counted from the case list the way the report counts them. `v_proven`, `v_partly` and `v_not` are modules judged PROVEN, PARTLY PROVEN and NOT PROVEN. `sec_crit` and `sec_high` are critical and high security findings. Each is a number, with no rule or finding text.